In a wedding-planning app on Claude Managed Agents, one subagent researches caterers while the main conversation continues. The main reply types out live, yet the caterer card stays blank until its work is finished. The developer had turned on live text only for the session-level stream.

Event deltas, the beta feature (header `managed-agents-2026-04-01`) that previews text during generation, work on both stream endpoints through the `event_deltas[]` parameter:

- Session-level stream: `GET /v1/sessions/{session_id}/events/stream`
- Session thread stream: `GET /v1/sessions/{session_id}/threads/{thread_id}/stream`

A subagent's previews appear on that subagent's own thread stream. To fill the caterer card live, open the subagent's thread stream and opt in there, since the opt-in applies to each connection:

```text
GET /v1/sessions/{session_id}/threads/{thread_id}/stream?event_deltas%5B%5D=agent.message
```